**Recognizing a `uprof_` object**

An identifier such as `uprof_011CZkZCu8hGbp5mYRQgUmz9`, paired with `"type": "user_profile"`, marks a user profile in the Claude API. The sample profile returned by List User Profiles (`GET /v1/user_profiles`) shows what accompanies that `id`: the timestamps `created_at` and `updated_at`, a `name`, a `metadata` object, an `access_type` such as `"application"`, an `enforcement_actions` array, an `enforcement_status`, and the objects `external_user_details` and `programs`.